The Linked platforms page in the Claude Console is where a customer manages linked billing, the beta feature that bills Claude usage in a partner's product to the customer's own Claude Platform organization. On that page the customer can change the monthly spend limit set for a link, and it can also unlink, which is possible at any time.